**Q: I had fast mode going on Opus 5.5, switched to Fable 5.2 in Claude Code, and the `↯` icon vanished. I thought Fable supported it?**

Fable 5.2 does support fast mode, the faster configuration with a higher per-token cost, but enabling it on another model doesn't carry over. Switching to Fable 5.2 turns fast mode off unless you turned it on while using Fable 5.2. Run `/fast` now that you're on Fable 5.2 to enable it.

On the Anthropic API, that choice then lasts across sessions until you turn fast mode off or turn it on with another model. The exception is per-session opt-in, which resets fast mode every session.